Headcounts for the lunch and dinner sittings have to be combined in a catering company's Go planner. The developer's handler ends with `return input.A + input.B`, which does not match the signature it is supposed to have.

A handler for the Go SDK's beta tool runner returns an `anthropic.BetaToolResultBlockParamContentUnion` and an `error`. To send text to Claude, set the union's `OfText` field to a pointer to an `anthropic.BetaTextBlockParam` and return `nil` for the error. The sum is a number, so it is formatted as a string first:

```go
func(ctx context.Context, input CalculateSumInput) (anthropic.BetaToolResultBlockParamContentUnion, error) {
	return anthropic.BetaToolResultBlockParamContentUnion{
		OfText: &anthropic.BetaTextBlockParam{Text: fmt.Sprintf("%d", input.A+input.B)},
	}, nil
}
```

`CalculateSumInput` is the handler's input struct with `int` fields `A` and `B`. Other structured results, such as a JSON object, are likewise encoded as a string before they are returned.